**Sending a readable request body while debugging**

Andre, a network engineer, is capturing Claude Code's outgoing requests to debug a connection problem. The bodies arrive compressed, and he unpacks each capture with a separate script before he can read it.

On Claude Code v2.1.321 or later, a mod (a plugin with hooks) can switch that compression off from an `http.fetch` hook. On Claude Code's own requests, marked by a `next.origin` of `{ plugin: 'engine', tier: 'core' }`, the field `e.init.compress` is set when Claude Code compresses the body after the hook. The hook itself already has the plain version, since `e.init.body` holds the uncompressed body. To send it uncompressed, Andre clears the field:

```js
return next({ ...e, init: { ...e.init, compress: undefined } })
```

Where the built-in guard is loaded, his hook doesn't get these events unless the mod counts as his organization's.